A tech lead named Samir is turning a Model Context Protocol (MCP) proposal into tickets for his server team. He needs to separate what the protocol requires from what is merely good advice, and the proposal's title makes the cart-ID technique sound mandatory.

SEP-2567, "Sessionless MCP via Explicit State Handles" (Final, created 2026-03-11), sorts into three levels. Its normative content is the removal of sessions from MCP. Session-independent list endpoints (`tools/list`, `resources/list`, `prompts/list`) follow from that removal. Explicit state handles, meaning IDs returned by a creation tool and accepted by later tools, are guidance that fills the gap.

The specification documents and recommends handles as a tool-design pattern, much as it might document pagination or error-message conventions, but it does not implement them. Samir can file session removal as the protocol item and handle design as a team decision, confirming authoritative requirements against the current specification and changelog.